**Which scope reads a Connector Request**

Three scopes allow a Claude Enterprise organization to read the requests that its members made for one directory connector. On an Admin API key, `read:connectors` works and so does `read:org_audit`. On a Compliance Access Key, the scope is `read:compliance_org_data`, with one restriction: the Compliance API has to be enabled for it to be accepted. These are the credentials for Get Connector Request, the Claude API operation at `GET /v1/organizations/connector_requests/{directory_connector_id}` in the Connectors API, which is in beta.